After the bell, an algebra teacher sorts her exit tickets into three piles and wonders what to do with each one tomorrow.

The math teacher plan from the `k12-lesson-differentiation` skill, in anthropics/k12-teacher-skills, closes with Next Steps, which assigns a move to every pile:

```markdown
**Got it (exit ticket passes):** [connect to forward standard or upcoming lesson]
**Almost there:** [targeted small-group or conferring move — specific gap to address]
**Needs re-teaching:** [specific reteach strategy or Tier 2/3 flag if gap is persistent]
```

Students who passed are connected to the forward standard, the later standard their work builds toward, or to an upcoming lesson. Those who nearly made it get a targeted small-group or conferring move aimed at a named gap. The third pile gets a specific reteach strategy, or a Tier 2/3 flag if the gap is persistent.